**When a connected server needs more from you mid-task**

An analyst has Claude Code connected to an MCP server for her reporting tool. Partway through a tool call, the server asks for broader permissions. Another server sends her to a web page, and she wants to finish there before the call moves on.

Claude Code 2.1.288 handles both cases. It added a re-authenticate prompt that appears when an MCP server asks for more OAuth scope during a tool call.

It also changed MCP URL prompts, for servers that can't report when the user is done. With those servers, the prompt now waits for "I'm done, continue" before the tool call continues, so that the user can finish in the browser first. She completes the step on the web page, returns to Claude Code, and chooses "I'm done, continue".